**Why is my Admin API key going out as a Bearer header?**

*After upgrading the Anthropic SDK, I noticed my `sk-ant-admin` key is sent in `authorization: Bearer`. I thought API keys always go in `x-api-key` and Bearer is just for OAuth tokens. Bug?*

That's expected. Anthropic's Admin API, the organization-management API under `/v1/organizations/*`, accepts an API key in either header: `x-api-key` or `authorization: Bearer`. The SDK and `ant` CLI releases that send API version `2026-10-21` use `authorization: Bearer` for API keys.

In raw HTTP calls you can pick either form. The header doesn't turn the key into an OAuth token, though: endpoints that require an `org:admin` OAuth token, such as service accounts, still reject API keys.